**Q: I triage dropped-thinking reports from Claude for three teams. How do I decide who owns each one?**

Sort by the `reason` in each `input_transformations` entry, which the Claude Messages API returns under the beta header `thinking-binding-controls-2026-08-01`. Preserved thinking distinguishes three causes:

- `prefix_binding_mismatch`: the history you sent changed, so look for the code that rewrote earlier content.
- `model_binding_mismatch`: the conversation switched to a model that cannot read the `thinking` block. This is not a bug in your code.
- `organization_binding_mismatch`: a block from Claude Fable 5.2, Claude Mythos 5.2, Opus 5.6, Sonnet 5.5+ or Claude Haiku 5.5 was sent by another account.

Later checks add values, so ignore any reason you don't recognize.